For human reactions to change how an agent works, something has to collect them, set them against the agent's original suggestions, and turn the difference into a small, focused edit of the base skill, the file of domain knowledge and instructions the agent runs from. In the self-improvement loop that Warp built, an observer agent does this on a schedule instead of once per task. Warp names it the outer, or improver, skill.